**`auto` versus `always_ask` for new Managed Agents custom tools**

`auto` is the recommended `permission_policy` for a new custom tool (a tool that your application runs) in Claude Managed Agents, provided its client checks `evaluated_permission` on each `agent.custom_tool_use` event before running anything. `always_ask` is recommended in three situations: a person must approve the call, you can't undo the tool's effects, or relayed end-user text alone should not make the tool run.

```json
"permission_policy": { "type": "auto" }
```